**I commented `@claude` on a GitLab issue and nothing happened at all. Where do I even start looking?**

Start by checking whether a pipeline ran. Claude Code for GitLab CI/CD, a beta integration maintained by GitLab, does its work inside a CI/CD job, so Claude can only answer if something launched that job. The trigger can be a manual run, a merge request event, or a note event listener or webhook that reacts to comments. If no pipeline started after your comment, the problem lies in the trigger setup and Claude never saw the request. Once the pipeline does fire, move on to confirming that `ANTHROPIC_API_KEY` or your cloud provider variables are present and that the mention trigger is configured.